**The `web_search` entry in `tools`**

`web_search` is the fixed `name` of the web search tool in the Messages API. The tool is added with a single entry in the request's `tools` list, and that entry's `type` selects the version of the tool:

```json
{
  "type": "web_search_20260209",
  "name": "web_search"
}
```

The version shown, `web_search_20260209`, was used in a Claude Academy demo recorded in September 2026 on Claude Sonnet 5 (`claude-sonnet-5`). Current versions are listed in the tool reference, which is the place to copy the `type` value from.